No `anthropic-beta` header is required to let a current Claude model ask your application to run shell commands. One tool version works across the whole current lineup, and its acceptance reaches back to Claude Sonnet 3.7, a model that is now retired. Any project starting today should pick that version of the Claude API bash tool, `bash_20250124`, which is declared in the `tools` array like this:

```json
{"type": "bash_20250124", "name": "bash"}
```